Anthropic's "The Enterprise AI Transformation Guide for Retail" presents three real-world examples of companies that deployed Claude, Anthropic's AI model. The first is Shopify, a global e-commerce platform. L'Oréal, a global beauty company, is the second, and the third is Lotte Homeshopping, a Korean home shopping operator. The guide offers them as illustrations of how AI transforms retail operations.